**Decision guide: does a pattern qualify as a new detector?**

The fraud-detection skill in Anthropic's anthropics/healthcare repository screens claims with 22 detectors, D1-D22. When its propose-detectors step finds a candidate pattern, five questions settle whether the candidate is proposed as a deterministic detector. All five must be answered favorably, which PROPOSE-DETECTORS.md gives as the reason most candidates won't make it.

**Gate 1, determinism.** Can the pattern be written as a SQL predicate over the corpus and reference tables, so that it fires with no LLM involved?

**Gate 2, citation.** Does the candidate name a public rule or table that the finding traces to? The listed examples are NCCI, CFR, state policy and a fee schedule.

**Gate 3, false-positive sweep.** When the predicate runs against the corpus's clean claims, does it return nothing? One hit or more rejects the candidate.

**Gate 4, non-duplication.** Is the pattern absent from what D1-D22 already cover? The `scripts/dNN-*.js` headers are the place to check.

**Gate 5, reference availability.** Is the cited table already in reference.duckdb, or does REFERENCE-DATA.md say where to fetch it? Either one satisfies the gate.

**Reading the outcome.** Five passes make a deterministic detector proposal. A failure at gate 1 or gate 2 opens a second route: if the pattern is real and recurring, it becomes an adjudicate-time check, a written instruction for judgment cases, rather than a detector. PROPOSE-DETECTORS.md names that fallback for the first two gates only.